Most of a music-lesson scheduling assistant works normally after the company starts encrypting its Claude data with its own key, but one function has gone quiet. The developer is about to build a replacement by hand.

A quicker first step is to check whether the function is one that customer-managed encryption keys (CMEK) turn off. Anthropic keeps two separate lists of such features, one for Claude Platform and one for Claude Enterprise, so she consults the list for the product her company uses. The assistant calls the Claude API, which makes it the Claude Platform list. If the feature isn't there, and the symptom matches none of the documented CMEK causes, such as the `cmek_key_disabled`, `cmek_key_network_blocked` or `cmek_key_unreachable` errors, the Anthropic account team is the contact.